The Claude Messages API caps how many JSON values a request body may contain. Strings, numbers, booleans, nulls, arrays and objects all add to the total however deeply they are nested, and object keys are excluded. This message therefore contributes three values, one object and two strings:

```json
{"role": "user", "content": "Hello, Claude"}
```

Going over the cap calls for a request with fewer values and returns a 400 coded `request_json_values_limit_exceeded`.